**Support-bot developer asks:** Do I have to construct a fresh Anthropic client for every ticket thread just so the traces carry that thread's ID? That feels wasteful. Java, by the way.

**Answer:** One client is enough. In the Anthropic Java SDK, the OpenTelemetry conversation ID is a request option set on an individual call. Build it with `OpenTelemetryRequestOptions`, wrap it in `RequestOptions` through `.openTelemetry(...)`, and supply the result as the second argument of `client.messages().create(params, ...)`.

```java
var message = client.messages().create(params, RequestOptions.builder()
    .openTelemetry(OpenTelemetryRequestOptions.builder().conversationId("conv_42").build())
    .build());
```

Replace `"conv_42"` with the ID of the thread being handled. The per-call class is `OpenTelemetryRequestOptions`, which is distinct from the client-level `OpenTelemetryOptions`.